To call Claude Opus 4.7 through bedrock-runtime on Amazon Bedrock, a developer names the model with both a `global.` and an `anthropic.` prefix:

```
global.anthropic.claude-opus-4-7
```

The other Amazon Bedrock listing, the one without the bedrock-runtime label, keeps only the second prefix:

```
anthropic.claude-opus-4-7
```

Code ported from the Claude API, where Opus 4.7 is simply `claude-opus-4-7`, therefore needs its model string changed to whichever of these two forms matches the Bedrock listing in use.